**Q: What's the actual process for getting our company onto Claude Mythos 5? Is there a waitlist, or a paid tier we upgrade to?**

Access to Claude Mythos 5 runs through verification. The model is available only to organizations that have been verified through one of Anthropic's verification programs, and the Cyber Verification Program is one example. To request access, your organization applies to the program that covers its use case, so start by identifying which program matches the work you plan to do. The Cyber Verification Program is described at https://support.claude.com/articles/14604842. The model's status, "Active (verification required)", reflects the same rule: Claude Mythos 5 is in service, but an organization has to be verified before it can use the model.